**What is it called when a web page or document hijacks an agent?**

*Someone showed me a document with hidden text that told an AI agent to ignore its task. Does that have a name, and should I worry about it in Claude Managed Agents?*

The name is prompt injection: hidden instructions in content that an agent reads steer the agent. Claude, on the models that Managed Agents (beta) supports, such as `claude-opus-5-5` and `claude-sonnet-5-5`, is inherently resilient to it.

Resilience is still model behavior, and model behavior is not a security control. A Managed Agents deployment therefore depends on its security settings, such as a small tool set, limited networking, and approvals for risky actions, to limit the effect if an injection attempt succeeds. Configure those settings whichever supported model you choose.